The `/ip-legal:infringement-triage` skill, part of the ip-legal plugin in Anthropic's claude-for-legal repository, has a trade secret mode that includes a check of "reasonable measures" taken to keep information secret. It instructs Claude to look at five kinds of measure. The first is nondisclosure agreements (NDAs) with employees, contractors and counterparties, including their scope and whether they were signed and enforced. The other four are access controls, marking, exit interviews with return of materials on termination, and trade-secret policy and training.